A cent is the value of each unit that Google Cloud receives in usage reports for Claude Models on Google Cloud (Anthropic managed). The usage and cost data can be queried with the Usage and Cost Analytics API (beta) or viewed in the Claude Console, on its **Usage** page and its **Cost** page. Anthropic is the party that measures the usage. The $0.01 USD unit that it reports in is named the Claude Consumption Unit.